**Q: How does the TRES Finance plugin actually talk to TRES data, and which tools does it expose?**

The TRES Finance plugin for Claude Code bundles an MCP connector, the TRES Finance MCP server, located at `https://ai.tres.finance/mcp`. That server provides GraphQL tools for both querying and mutating TRES data, so it supports changes as well as reads. It offers six tools:

- `build_query`
- `execute`
- `get_schema_summary`
- `get_viewer`
- `validate_query`
- `introspect`

Several of the plugin's skills work through this server. For example, `tres-settings-management` views and modifies settings via the TRES MCP GraphQL API, and `tres-rollup-rules` uses the same API to list and delete rollup rules.